`break tail` is the labelled break that ends a Go loop tailing a Claude Managed Agents session from inside the `event.AsAny()` type switch. It runs on a `BetaManagedAgentsSessionStatusIdleEvent` whose `StopReason.Type` is anything other than `"requires_action"`. When the type is `"requires_action"`, the session is waiting on the client: streaming goes on, and every paused call is answered at its own event.

```go
tail:
for stream.Next() {
    event := stream.Current()
    switch event := event.AsAny().(type) {
    case anthropic.BetaManagedAgentsSessionStatusIdleEvent:
        if event.StopReason.Type != "requires_action" {
            break tail
        }
    }
}
```